`track_progress: true` is an input of `anthropics/claude-code-action@v1` that enables tracking comments for pull request reviews, like those in v0.x of the action. The tracking example in the Claude Code Action solutions guide sets it as follows:

```yaml
- uses: anthropics/claude-code-action@v1
  with:
    anthropic_api_key: ${{ secrets.ANTHROPIC_API_KEY }}
    track_progress: true
```

That example is triggered by four `pull_request` types: `opened`, `synchronize`, `ready_for_review` and `reopened`.